People who chat with Claude, keep work in Projects, produce Artifacts, use Design and Slides, schedule tasks or run code for analysis can do so when their organization routes inference through its own configured provider. The same goes for Memory, global languages, the Claude tab and its Auto mode, and accessing, uploading and exporting files. Limits or setup steps apply to some: Auto mode, for example, must be enabled by an administrator. Together these form the everyday-work features of Claude Desktop on third-party (3P).